`typ`, `agent_id`, and `resource` are three things that Keycloak, an open-source identity and access management server, leaves unchecked in workload authorization grants from a self-hosted Claude Managed Agents deployment. The setup supplies a substitute for each: the required claim `platform` replaces the `typ` check, one user per agent and subagent replaces the `agent_id` check, and a dedicated realm replaces the `resource` check. Skip none of these steps. Before the realm goes into use, run the tests for accepting grants, including the ones that belong to the deployment's operator.